Thinking blocks are the parts of a Claude API response that hold Claude's reasoning before its answer. When an application returns those blocks in a later request, the model it calls sets which of them remain in the context. Some models, such as Claude Opus 5.5, keep blocks from all earlier turns, while Claude Haiku 4.5 keeps only those of the turn in progress. Either way, the developer doesn't need to remove any thinking blocks from the conversation history.